**Q: My user answered two minutes after Claude finished a long reply, yet the Messages API prompt cache had already expired. Doesn't the five-minute timer start when the reply ends?**

The timer starts earlier than that. The prompt cache expires five minutes after the start of the most recent request that used it, so the time Claude spends replying comes out of the same window. If Claude takes four minutes to reply, the user has only one minute left to send the next message.

When users often need more time, add `"ttl": "1h"` to `cache_control` for a one-hour cache. Writing to that cache costs twice as much as normal input, so it saves money only if at least two later requests read the cached text.